**Personal slash commands in Claude Code that work in all my repos: where do they go?**

There are two places, both in your home directory. Skills go in `~/.claude/skills/`, each as a folder with a `SKILL.md` file plus any supporting files. Single-file commands go in `~/.claude/commands/`. Both are available in all your projects on that machine, and the formats match the project-level `.claude/skills/` and `.claude/commands/` directories.

You invoke them with `/skill-name` or `/command-name`, and they can also run when Claude matches the task to one. For something new, a skill is the recommended form, because it can bundle reference docs, templates, or scripts alongside the prompt.